Elena, a mobile developer, starts tmux in iTerm2 with the `-CC` flag out of long habit. Her tmux version is new enough and both tmux options, `focus-events` and `allow-passthrough`, are `on`. A Claude Code mod that shows app screenshots still gives her only faint descriptive text.

The screenshots are `Image` elements, and tmux inside iTerm2 (3.5 or later) carries extra conditions for them:

* tmux runs without `-CC`
* Claude Code's fullscreen rendering is on
* `CLAUDE_CODE_ALT_SCREEN_FULL_REPAINT` is unset

Elena should run tmux without `-CC`, enter `/tui fullscreen` at the Claude Code prompt, and check that the variable isn't set. The general tmux requirements still hold, including Claude Code v2.1.310 or later and tmux 3.3 or later. In iTerm2, the tmux window must also be no bigger than the iTerm2 window.